Accounts `804820989669` and `915198916910` both belong in an AWS CloudTrail audit of Enterprise Frontier Safeguards (EFS, beta on Claude Platform), but in different places. The first is named in the Claude Console's setup files and makes the `AssumeRole` calls into the IAM roles created for your Amazon S3 bucket. The second is the `userIdentity.accountId` on Anthropic's calls to a customer-managed key, where `userIdentity.principalId` ends in `:anthropic-cmek`. Compare each kind of call against its own account number.